`compact_before_next_turn()` triggers compaction on demand in the Claude SDK tool runner (beta). After the call, the runner compacts the conversation before its next turn, so you decide when the history is shortened. The helper needs a beta header. Ruby spells it `compact_before_next_turn`. TypeScript, Java and PHP use `compactBeforeNextTurn()`, and C# and Go use `CompactBeforeNextTurn()`.

```python
runner.compact_before_next_turn()
```